One shared client library wraps every model call at a verified research organization, and its maintainer is deciding where to add a branch for replies in which the model declined. Usage logs from the Claude Mythos 5 route show no such case in months, so a reviewer calls the branch dead code.

Those logs come from the one exception. Claude Mythos 5 ran no safety classifiers, so `stop_reason: "refusal"` does not occur on it.

The library also routes to Claude Fable 5, Claude Fable 5.1 and Claude Fable 5.2, which can all return that stop reason. So can Claude Mythos 5.1, which runs safeguards that depend on the access program. The maintainer should keep the branch and check `stop_reason` for `"refusal"` on those four models, so that callers don't treat a refusal as a normal answer.